**Limiting artifact reads without disabling artifacts in Claude Code**

Sometimes the goal is to limit Claude Code's reading of artifacts, which are interactive pages hosted on claude.ai, while leaving the feature itself on. Denying `Artifact` under `permissions.deny` is the wrong tool for that, because it switches artifacts off. Reads are restricted with a separate permission rule placed in either the `ask` or the `deny` list, and that rule is `WebFetch(domain:claude.ai)`.